A contractor named Tomasz is writing a small HTTP client for a dental clinic's appointment system. He has relative paths such as `/scheduler/schedules` but does not know what to put in front of them, and he would also like the machine-readable description of the API.

Both answers appear in the Scheduler reference of the Zoom plugin, a partner-built Claude plugin in anthropics/knowledge-work-plugins. It gives the base URL for the Zoom Scheduler API as `https://api.zoom.us/v2`, so the list-schedules call goes to:

```
GET https://api.zoom.us/v2/scheduler/schedules
```

The same reference names the canonical OpenAPI JSON, the document it mirrors, as https://developers.zoom.us/api-hub/scheduler/methods/endpoints.json. For authentication details, the reference points to a sibling file, `authentication.md`, in the same `references` folder.